**I thought each Claude API Workspace had its own CMEK settings that I could repoint at a different KMS key whenever I liked. Is that how it works?**

Not quite. CMEK (customer-managed encryption key) external key configs are scoped to the organization, and Workspaces attach to a config. You create one with `POST /v1/organizations/external_keys`, and it belongs to the calling organization.

Repointing is limited as well. As soon as any workspace references a config, its provider fields become effectively immutable, because data that is already encrypted needs that config to be decrypted. Confirm the values in `provider_config`, such as `kms_arn` for AWS or `key_name` for Google Cloud, before a workspace attaches to the config.